**Q: Help me place Claude Opus 5 on the map. Is it a small refresh of Opus 4.8, or basically a Fable model?**

Neither. In capability, Claude Opus 5 is a step-change over Claude Opus 4.8. It is built for complex agentic coding and enterprise work, and it is strongest on deep reasoning, agentic and long-horizon work, and test-time compute scaling. In adoption effort it is a drop-in upgrade, with the same feature set as Opus 4.8 and the same $5 input / $25 output per million tokens.

Against Fable, Opus 5 is the cheaper option rather than the equal one. It costs half as much as Claude Fable 5.1, which is priced at $10 / $50. The Fable models remain the highest-capability tier.